**Managing who belongs to a team in Zoom Revenue Accelerator**

An integration that needs to see a team's members, assign members or unassign them uses one Zoom Revenue Accelerator API path with three different methods, shown here in that order beside their operation IDs:

```
GET    /zra/team/{teamId}/team_members   ListTeamMembers
POST   /zra/team/{teamId}/team_members   AssignTeamMembers
DELETE /zra/team/{teamId}/team_members   UnassignTeamMembers
```

In the Zoom plugin's endpoint inventory in anthropics/knowledge-work-plugins, the shared path for this work ends in `team_members`, which is separate from the `team_managers` path used for managers.